**Migration checklist time. Which of my old prefill tricks turn into plain text in the user message?**

Two that people often ask about are refusals and reminders. On Claude 4.6 and later models and Claude Mythos Preview, last-turn prefill (a partial assistant message for Claude to continue) is rejected with a 400 error.

If you prefilled to steer around unnecessary refusals, a clearly written `user` message should be sufficient, because these models are much better at appropriate refusals. If you prefilled periodically in very long conversations to refresh context or keep Claude consistent in its role, inject those same reminders into the user turn. Continuations of interrupted responses also move to the user message, together with the final text of the interrupted response.